**Porting an async tools loop from Python to .NET. What are the C# equivalents of `max_retries=10`, the `wait_20261101` dict and `"status": "running"`?**

In the Claude C# SDK, each one becomes a typed object or property:

| Python | C# |
| --- | --- |
| `anthropic.Anthropic(max_retries=10)` | `AnthropicClient client = new() { MaxRetries = 10 };` |
| The wait tool dict in `tools` | `new WaitTool20261101 { MaxWaitSeconds = 600 }` in a `List<ToolUnion>` |
| `"status": "running"` | `Status = ToolResultBlockParamStatus.Running` on a `ToolResultBlockParam` |

The logic carries over unchanged. You answer a slow call immediately with the running status, then send another `tool_result` for that call when the work is done. The 600 seconds is the longest single wait: the Messages API tells Claude the limit, and your C# code applies it. No beta header is needed for async tools.